Model selection is held back on purpose during Claude API cost optimization until every lever that leaves the intelligence ceiling alone has been worked. The reason is that the model itself constrains that ceiling. One exception exists: a project with an eval that is running a hillclimb loop, which changes one thing at a time and keeps or reverts it, can explore model and effort combinations early. Without an eval, nobody can see when a stronger model at lower effort is cheaper, and a swap remains the riskiest change.